`max_tokens` has to exceed `thinking.budget_tokens` on a Claude API extended thinking request, but only while interleaving (thinking after tool results) isn't in effect. Without interleaving, these request fields return a 400 `invalid_request_error`:

```json
{
  "max_tokens": 4096,
  "thinking": {"type": "enabled", "budget_tokens": 6000}
}
```

There are two repairs: raise `max_tokens` above 6,000, or bring the budget below 4,096.